**Claude Desktop v18.33141.0 and computer use**

Claude Desktop v18.33141.0 is the minimum version for computer use on Team and Enterprise plans, where the feature is in public beta and an Owner must also turn it on. Computer use lets Claude open apps and control the screen. If the installed version is still below v18.33141.0 after updating from claude.com/download and restarting, check for updates again later. Where a device policy turns off auto-updates, ask the administrator for v18.33141.0 or a later release.